**Billing Claude API requests to a customer's organization**

Some apps want each customer's own Claude organization to pay for the Claude API requests made on its behalf. The app establishes a connection to the customer and afterward bills requests to them. The Claude Platform OAuth feature for this is Linked billing, and its walkthrough, titled "Link and bill a customer", uses a test customer as the first one to link. Linked billing is in beta on the Claude API: requests that send `billing_policy` need the beta header `user-profiles-billing-2026-10-01`, and other requests don't. As prerelease software it can change and might not suit production use.